**Q: Some of our developers have personal claude.ai accounts as well as work ones. Can I make Claude Code accept only our company's organization at sign-in?**

For claude.ai logins, yes. Set `forceLoginOrgUUID` in Claude Code managed settings, and claude.ai logins are restricted to your organization in the terminal, the VS Code extension, and the Agent SDK. Before v2.1.212, only terminal logins applied this key.

It has two limits. Don't rely on `forceLoginOrgUUID` to restrict the organization for Claude Console logins, and be aware that Claude Code doesn't check it for gateway sign-in.

Setting it also blocks, at startup, sessions authenticated by `ANTHROPIC_API_KEY`, `ANTHROPIC_AUTH_TOKEN`, or `apiKeyHelper`.